A valid key can get the same 400 from every Compliance API endpoint when the API is off for the key's organization or parent organization. This happens before the API is first enabled and returns if an administrator switches it off. (Certain endpoints stay available to a linked Claude Console organization with Enterprise Frontier Safeguards.) The remedy is to enable the API and send the request again. The error type is `invalid_request_error`, and the message reads `Compliance API is not enabled for this organization`.